**Our finance team wants people to see roughly what their Claude Desktop usage costs. Can an admin switch that on centrally?**

Yes. Claude Desktop v1.37937.0, released on 2026-08-25, added three managed configuration keys for cost estimates. These are the MDM key names, which you deploy through a plist or the registry:

- `inferenceModelPricingEnabled` is a `boolean` that shows the estimated cost.
- `inferenceModelPricingMultiplier` is a `number` that acts as a price multiplier.
- `inferenceModelPricing` is an `object[]`, a list of model pricing entries.

All three first shipped in v1.37937.0, so check that your devices run that release or a later one. If you configure the app with a local file or a bootstrap URL instead of MDM, the same settings have a JSON form under `models.pricing`.